# How to check what members can do with Claude Desktop, browsers and remote access

Use the Compliance API to read the settings enforced for one organization.

**1. Request the settings.** Send the `anthropic-version` header, put your key in `x-api-key`, and supply the organization's UUID:

```http
GET /v1/compliance/organizations/{organization_id}/settings
```

An organization that is unknown or outside the key's hierarchy returns 404.

**2. Check sign-in.** `claude_desktop_organization_required` ("Require this organization in Claude Desktop") shows whether members who also belong to another organization must switch to this one when signing in to Claude Desktop. Device management or another organization's settings can prevent the switch, and people can still sign in with a different account.

**3. Check browser use.** Five booleans apply:

- `built_in_browser_enabled` ("Built-in browser"): Claude can open websites in the desktop app's built-in browser.
- `built_in_browser_data_import_enabled` ("Import cookies from other browsers"): members can bring cookies and site data into that browser.
- `claude_in_chrome_enabled` ("Claude in Chrome"): members can use Claude in Chrome.
- `browser_captcha_attempts_enabled`: members can have Claude attempt CAPTCHAs and other human verification challenges while it works in a browser.
- `browser_sign_in_code_lookup_enabled`: members can have Claude find and use one-time sign-in codes while it works in a browser.

**4. Check remote access.** `claude_code_remote_control_enabled` ("Remote Control") shows whether members can continue a Claude Code session running on their computer from claude.ai or the Claude mobile app. `claude_code_trusted_devices_required` ("Require trusted devices") shows whether each new device must be verified before it can connect remotely to Claude on that computer.